Developers who embed Zoom Virtual Agent in an Android app through a WebView may need help with bridge callbacks written in Java or Kotlin, handling URLs natively, relaying `support_handoff`, or keeping the embedding lifecycle-safe. Those four needs are the stated scope of one skill in the partner-built Zoom plugin for Claude, which Anthropic's knowledge-work-plugins GitHub repository hosts. That skill is named `virtual-agent/android`.